**Workflow and workflow run: the two terms**

A *workflow* in Claude Managed Agents (beta) is a program, written by the agent itself, that runs many agents in phases and combines what they return. A *workflow run* is the server's execution of that program in the background. The feature that allows both is called dynamic workflows. While a run proceeds, the agent that started it is free to do other work or to end its turn. Every agent in a run uses tokens, so the session needs a budget.